**`ANTHROPIC_FOUNDRY_RESOURCE` in Claude Code**

`ANTHROPIC_FOUNDRY_RESOURCE` is the environment variable that tells Claude Code the name of a Microsoft Foundry resource. It takes the bare resource name only. A valid name is 2 to 64 characters long, uses letters, digits and hyphens, and has no hyphen at the start or end. An endpoint URL or a host name is not accepted. When the endpoint is `https://my-resource.services.ai.azure.com/anthropic`, the variable should be set like this:

```text
ANTHROPIC_FOUNDRY_RESOURCE=my-resource
```